**Q: I'd like my dashboard to separate "model was busy" from "we got throttled" from other model failures in Managed Agents. Do the error events distinguish those?**

They do. `session.error` events in the Claude API's Managed Agents beta report model failures with three error types:

- `model_overloaded_error`: the model is currently overloaded. It is emitted after automatic retries are exhausted.
- `model_rate_limited_error`: the model request was rate-limited.
- `model_request_failed_error`: a model request failed for a reason other than overload or rate-limiting.

Group your dashboard on `error.type`. All three variants also include a `message` and a `retry_status` of `retrying`, `exhausted` or `terminal`, which tells the client what to do next. Fetch them with `GET /v1/sessions/{session_id}/events?types[]=session.error`.